**I review pull requests for our agent's tool layer. What rule should I enforce so that preserved thinking survives tool changes?**

Enforce two rules. First, each tool's text is frozen for the life of a conversation, so a conversation keeps sending the definitions that it started with. Second, tools are added or withdrawn by reference, not by rebuilding the list of plain tools.

These rules address the two tool-related breaks in the Claude API's prefix check, the test that the conversation ahead of a replayed `thinking` block is unchanged on models such as Claude Fable 5.1. `tool_schema_changed` follows an edit to a tool's description or `input_schema`, and `tool_set_changed` follows the addition or removal of a plain tool. Under the `inline-tools-2026-09-15` beta, appending a `tool_addition` that carries a new definition is another accepted route.